**Q: We just turned on Claude Tag in Slack, but getting credentials for our other tools will take weeks. Is Claude useless until we connect something?**

No. Claude Tag starts delivering work before an admin adds a single connector, which is a credential that lets Claude act in an outside tool such as Datadog or Jira. Working from Slack content alone, Claude can do four kinds of jobs:

- catch a team up on a channel or a thread
- triage a request channel
- turn a discussion into a doc
- track a project from channel history

Your teams can begin with those tasks now, and you can add connectors as the credentials arrive.